A clinician advising a study team reads the drafted description of the study population and wants to reword a paragraph herself. She asks whether the output of the clinical-trial-protocol-skill, in the anthropics/life-sciences repository, can be changed by hand.

It can. Steps 2 through 4 save their waypoints, the skill's stored step outputs, as human-readable markdown that users can edit directly:

```
02_protocol_foundation.md     Step 2, sections 1-6
03_protocol_intervention.md   Step 3, sections 7-8
04_protocol_operations.md     Step 4, sections 9-12
02_protocol_draft.md          Step 4, concatenated complete protocol
```

Foundation, design and population fall in sections 1-6, so her paragraph is in `waypoints/02_protocol_foundation.md`. The skill preserves the individual section files alongside the concatenated draft, and its reason for doing so is to make regeneration easier.